Claude Sonnet 5.5 is the model that Anthropic recommended as the replacement for Claude Sonnet 4.5 in its deprecation notice of September 30, 2026. Sonnet 4.5 was scheduled in that notice to retire on the Claude API on November 30, 2026. For the move itself, Anthropic pointed readers to its migration guide, which contains a checklist for each starting model, meaning the model that an application is moving from.